# Worked example: applying the sample configuration to a workspace that already has settings

The documentation of the Anthropic Terraform provider (public beta) gives this example for `anthropic_beta_claude_tag_slack_workspace`, the resource that manages a connected Slack workspace's Claude Tag settings. It passes a sample `slws_` workspace ID and a `settings` object:

```terraform
resource "anthropic_beta_claude_tag_slack_workspace" "example_beta_claude_tag_slack_workspace" {
  id = "slws_01Hq8TzW5mKc2YbX7vNd4RfJ"
  settings = {
    enabled      = true
    instructions = "Keep replies short."
  }
}
```

Suppose that the workspace was configured earlier in claude.ai and stores a `model` and a `guest_policy` of `restrict`. The guest policy decides what Claude does in a channel while a Slack guest is in it.

**What the first apply does.** Five stored settings are cleared when `settings` omits them: `enabled`, `instructions`, `model`, `environment_id` and `guest_policy`. The example names the first two, so the stored `model` and `guest_policy` are the ones exposed to clearing. The plan does not list them.

**The consequence.** Each cleared setting becomes inherited, and its old value cannot be restored. With `restrict` gone, Claude can end up answering in the workspace's channels while a Slack guest is in them. Adding the stored values to `settings` before applying keeps them.

**Taking the resource out again.** Destroying it later only removes it from the Terraform state, and the API keeps `enabled = true` and the instructions. A team that wants the workspace's settings cleared changes the argument, applies, and only then removes the resource:

```terraform
settings = {}
```